Sessions on a ticket-resale marketplace's build runners sometimes end abruptly. The team wants its Claude Haiku 4.5 coding agent to get a final review from a stronger model, but worries that a finished fix could vanish while the review is still running.

The review comes from the advisor tool (beta, type `advisor_20260301`), through which the executor model doing the work consults an advisor model. Anthropic's alternative system prompt for Haiku executors on predominantly coding or write-task workloads addresses the risk by ordering the steps. Among its triggers for a call is this one:

```text
- When you believe the task is complete. BEFORE this call, make your deliverable durable: write the file, save the result, commit the change. The advisor call takes time; if the session ends during it, a durable result persists and an unwritten one doesn't.
```

Under that instruction, the agent commits the fix first and requests the closing review second, so an interrupted session still leaves the work saved.